Strict Mode is the customization that enables DENY recommendations in the Prior Authorization Review Skill from Anthropic's anthropics/healthcare GitHub repository. It is meant for an organization that wants certain requests denied automatically instead of pended, and it is turned on by editing `rubric.md`. In the decision table's Action column, PENDING is changed to DENY for three problems: an unverified provider NPI (National Provider Identifier), invalid codes, and required criteria rated NOT_MET. Step 3 of "How to Apply These Rules" is then updated to match. The README still requires human review of all recommendations.